Research preview is the status of fast mode on Claude Opus 5, and it brings requirements beyond the speed setting. Fast mode runs the same model with faster inference, for up to 2.5x higher output tokens per second. To use it with `claude-opus-5` on the Claude API:

1. Contact your account manager to get access.
2. Set `speed: "fast"` on the Messages API request.
3. Send the `fast-mode-2026-02-01` beta header with that Messages API request.